Seven business days is the window within which most applications for the Claude Team plan for scientists are reviewed. The application comes from the lab lead or principal investigator (PI), who begins at claude.com/programs/team-plan-for-scientists and confirms an institutional affiliation to prove eligibility. Approval arrives by email, after which nothing further delays creating the workspace and sending invitations to group members.